**My agent depends on its memory between runs. Does `limited` networking break that?**

*Someone on my team said memory stores are now off limits in limited cloud sandboxes, and I'm a bit nervous, since our Managed Agents setup mounts one for every session.*

Your teammate's version is too broad. Mounted memory stores keep working in Claude Managed Agents (beta) sandboxes with `limited` networking, because the memory store restrictions apply only to Claude API calls. What they affect is sandbox code that changes memory stores by calling the Claude API. Deleting a memory store that way, for example, fails with a key from the session's organization and with a key from another organization. Keep the mount, and move any such API calls out of the sandbox.